Code Mode, the experimental Claude Code feature in which Claude makes tool calls from JavaScript, requires Claude Code v2.1.323 or later, on either release channel. An older version starts without Code Mode. It may show the reason `it isn't open to your account yet`, or it may not show that reason. Some setups need a later version than the base requirement, such as v2.1.331 or later for a cloud provider.